**Q: Someone told me Outtake's investigator agent actually pokes at the phishing pages itself. Is that true?**

It is. Outtake's Recon Agent, a long-running autonomous cyber investigator built on Claude with Claude Code and the Claude Agent SDK, can interact with malicious login pages directly. According to Anthropic's July 22, 2026 article on Outtake, the purpose is to see where stolen credentials actually go. The agent can also read, write, and run code. The article presents these abilities as what the agent uses to carry out its investigation workflow, which runs from gathering evidence about an impersonation to mapping the adversarial network behind it and producing a report.